**`temperature: 1.0` is rejected too (Claude API `2026-10-21`)**

`temperature`, along with `top_p` and `top_k`, is a sampling parameter that Claude API version `2026-10-21` removed. The value makes no difference: even the default triggers a 400 error in a Messages or Message Batch request. Delete the keys. Sampling then uses the defaults, including `temperature` 1.0, just as a `2023-06-01` request without them did.

```bash
curl https://api.anthropic.com/v1/messages \
  -H "x-api-key: $ANTHROPIC_API_KEY" \
  -H "anthropic-version: 2026-10-21" \
  -H "content-type: application/json" \
  -d '{
    "model": "claude-opus-5-6",
    "max_tokens": 1024,
    "messages": [{"role": "user", "content": "Hello, Claude"}]
  }'
```